A skill for Claude can have a correctly named folder and valid frontmatter and still be unfinished by Anthropic's standard. The builder should also ask whether the instructions are clear and can be acted on, whether errors are handled, whether examples are given, and whether links to references are clear. Those four questions correspond to items in the "During development" stage of the quick checklist, Reference A of Anthropic's Complete Guide to Building Skills for Claude.